Developers who inspect OpenTelemetry spans from the Anthropic TypeScript SDK's client gained the category of a refusal on those spans on 2026-12-14. Those who define custom tools got a change on the same date: a tool's input schema could now be given as a plain map. Both additions shipped in version 1.21.0 of the SDK.